# How to turn on Auto-connect for a managed MCP server with AD FS

**Auto-connect** (`oauth.autoConnect`) lets Claude Desktop 20.10192.0 or later sign a Windows user in to an administrator-managed MCP server with the Windows account and no click. These steps apply when the identity provider is AD FS and the server's **OAuth** setting is **Bring your own client**.

1. **Fill in the server entry.** Enter the **Client ID**. In **Authorization server**, enter a single address, the one that ends in `/adfs`. As an alternative, fill in **Authorization URL** and **Token URL**.
2. **Set the scope.** **Scope** is required and has to contain `openid`, which may be left out only when the sign-in flow is the OS identity broker. Add `profile` or `email` if the provider sends the user name or email address only with that scope. Claude Desktop doesn't load an entry that misses a required field.
3. **Turn on the Auto-connect switch.**
4. **Prepare each device.** With the Group Policy setting **Site to Zone Assignment List**, place the federation service address, such as `https://adfs.example.com`, in the Local intranet zone.
5. **Prepare the AD FS server.** Run this in PowerShell so that AD FS accepts the Windows sign-in:

```powershell
Set-AdfsProperties -WIASupportedUserAgents ((Get-AdfsProperties).WIASupportedUserAgents + "Windows NT 10.0")
```

The command affects more than Claude Desktop. Other browsers on Windows 10 and Windows 11 can also sign in with the Windows account afterward.

## What to expect afterward

Claude Desktop makes an attempt at app start, and another whenever an access token expires with no refresh token. A failed attempt is followed by a wait of up to four hours, so a fix made after a failure may not show immediately. A declined attempt can appear in the identity provider's log as a failed sign-in.